**Checking what a Claude Code session offers**

A tip written for Claude Code may mention a capability that a given user cannot reach, because some features are off by default or disabled by organization policy. Rather than guess, the user can ask the running session to show what is really available in it. The command that does this is `/help`.

```
> /help
```